# Worked example: one user's move to Claude Desktop on 3P

Dana's company is leaving Claude Enterprise for Claude Desktop on 3P, the desktop app with inference routed through a provider the company configures. The company has done its half by deploying the app and turning on import. The other half falls to each user, who copies their own history with an import on their own computer. The company has also set a cutoff date, the last day anyone can reach work in claude.ai.

**First import.** Dana opens Settings > Import & export and clicks "Import…". Her chats and projects are copied over. The copy happens once and doesn't stay in sync with claude.ai.

**Manual items.** Before the cutoff, she moves what the import leaves out:

- *Memory.* Her export contains it, but the import doesn't bring it in. She asks Claude in claude.ai to write out her memories and pastes what she wants into Global instructions under Settings > Cowork.
- *Personal instructions.* She copies the text from Instructions for Claude in claude.ai settings (labeled Instructions in the newer Settings layout).
- *Skills she built.* She downloads them from Customize > Skills. An admin could share them with everyone through a plugin marketplace.
- *Artifacts and files.* The final version of each artifact arrived as an output file, subject to a size limit, but earlier versions didn't, so she exports the ones she needs. A PowerPoint deck that Claude made isn't in any export, like Word, Excel, and PDF files, so she downloads it from the conversation.

**Cutoff day.** Dana runs the import again. It picks up the chats she started since the first run and creates no duplicates.